At a freight-tracking company, an engineer schedules an hourly job that looks for security sign-off changes in the company's Claude organization. The job selects records created during the past hour. One change never raises an alert, although it turns up in storage afterward.

Activities from the Compliance API Activity Feed can arrive late. A window based on `created_at` may already have moved on by the time such an activity is stored. A SIEM (security information and event management) rule over Security posture activities should therefore normally cover the time since its last completed run, measured by when each activity was stored.

Anthropic's sample rules call that time `stored_at`. It is not an Activity Feed field, so the engineer records it on the SIEM side. The sample queries leave the range out, and the engineer adds it when scheduling the rule.